**`--no-publish` and the `Published: <url>` line**

`--no-publish` keeps the HTML report of a `claude plugin eval` run local. Without it, Claude Code also publishes the report as a private artifact and prints `Published: <url>`, provided you're signed in with a claude.ai subscription and artifacts are available for your account.

```bash
claude plugin eval . --no-publish
```

In some setups, such as API-key authentication, no `Published:` line appears, and then the local `report.html` file is the report.